**Working out the financial year end for a Zoho Books ledger**

To find when a Zoho Books organisation's financial year ends, take the month in which the year starts and use the last day of the preceding month. The starting month is counted from zero, with `0` standing for January, so an index of `3` points to April and a year end of 31 March. Anthropic's month-end-prep skill, in the small-business plugin, reads this index from the `fiscal_year_start_month` field that the connector's `get_organization` call returns.